**Q: We share one Anthropic client across our Python app. One particular call needs a short timeout and extra retries, but I don't want to affect everything else. Do I have to build a second client?**

No. The Anthropic Python SDK provides `with_options()` for this situation. It overrides client settings for a single Claude API call and leaves the original client unmodified. Chain it in front of the request:

```python
client.with_options(timeout=5.0, max_retries=5).messages.create(
    model="claude-opus-5-6",
    max_tokens=1024,
    messages=[{"role": "user", "content": "Hello"}],
)
```

This request gets a 5-second timeout and up to 5 retries. Other code that uses `client` keeps whatever settings the client was created with.